# The S&P Global Plugin: Purpose, Contents and Limits

The S&P Global Plugin is a partner-built plugin kept in Anthropic's `anthropics/financial-services` repository on GitHub, under `plugins/partner-built/spglobal`. It brings S&P Global's financial data and analytics into AI workflows through a set of pre-built skills, which are markdown files that a model loads as context. Its intended users are financial professionals who want AI-assisted research, analysis and document generation grounded in S&P Global data.

Three skills make up the plugin: Tearsheets, Industry Transaction Summaries and Earnings Previews. The plugin's README lists the same requirement under each one, a subscription to the S&P Global LLM-ready API.

Although the plugin follows the Claude Cowork standard, it is not confined to Cowork. The skills are built on open standards, with MCP named as the standard in question, and they are designed to work across AI platforms and agent frameworks. The README describes all of the skills and the underlying data layer as platform-agnostic, and it adds: "If you want to use these skills in another environment, please do."

The README also sets expectations about how finished the skills are. It calls them starting points and encourages each firm to adapt the prompts, outputs and workflows to its own processes, templates and data needs. The skills are provided as-is, and neither the generated outputs nor the data are guaranteed to be correct. The warning is printed in bold: "Always verify outputs generated by an LLM for correctness."